**Interview Script for Collecting Application Answers**

Most answers in an application to Anthropic from a software vendor's link (for zero data retention or Enterprise Frontier Safeguards, EFS, in beta) sit with other teams. Hold these short conversations early.

**Legal**
- What are our legal name and addresses?
- In which country are we registered, under what number, and on what date?
- Who is the majority owner, and is there a record of ownership?

**Finance**
- Which of revenue, valuation, funding raised or number of employees is publicly available, and from what source? One figure is the minimum.

**Cloud admins**
- What are the IDs of our other Claude organizations?
- Which AWS accounts, Azure subscriptions and Google Cloud projects use Claude? Give project numbers for Google Cloud.

**Product**
- Do people outside the company use a product we built on Claude, and can they prompt the model?
- What is the product's link and a short description?

Tell Product that approval through the vendor covers internal use only, which we confirm in the application, and that EFS stays internal unless Anthropic approves us to offer it to customers.

**Security**
- Who is reachable 24/7 and on our email domain?

**The applicant**
- Is your identity verified in Anthropic's Verification Portal? If not, bring a government ID and take a selfie.

**Adjustments by type:** Public bodies and public universities add a government web page naming them and can drop the finance and majority-owner questions. Universities of either kind add an accreditation ID and can omit the registration number, while public bodies can omit registration details. Separate legal entities and government-owned or controlled labs, enterprises and funds still give registration details. An agency asked for a business check consults its account team or Anthropic support first.